Going from no setup at all to a working Claude API request involves a few early decisions. The developer settles on a model, decides how to build, and installs an SDK; those steps are set out at platform.claude.com/docs/en/home, on the page called Start building with Claude. After that comes the first API call, which takes minutes to learn from the Quickstart at platform.claude.com/docs/en/get-started.